**To flip a mode mid-session I have to rewrite the top-level `system` prompt, right? That's how I've always done it.**

With the Claude API's mid-conversation system messages, on models and platforms that support them, `system` can stay fixed. The Python orchestration-mode example, a session switch for default subagent fan-out, adds `{"role": "system", "content": ...}` entries to `messages` instead:

```python
self.messages.append({"role": "user", "content": user_input})
self.messages.extend(self._due_system_messages())
```

`_due_system_messages()` returns whichever mode notices are owed this turn: entry text, refresher or exit notice. Order matters. The user's message goes in first, because the placement rule requires a mid-conversation system message to follow a user turn. That position also leaves all cached bytes ahead of the notice unchanged.